Currently in beta, the Usage and Cost Analytics API is the recommended choice for new integrations that report Claude usage and cost. Compared with the legacy Usage and Cost API (`/v1/organizations/usage_report/messages` and `/v1/organizations/cost_report`), it offers more dimensions for grouping and filtering results. An integration that was already written against the legacy endpoints can be migrated to the Usage and Cost Analytics API.